**The analysis window in tres-rollup-rules**

In tres-rollup-rules, a skill of the TRES Finance plugin for Claude Code, the analysis window is an optional period that narrows only the discovery queries, so that Claude looks at recent, representative activity. It is not the date range of the rollup rule itself. With no period from the user, the skill analyzes all history, which it describes as fine and common. A period such as "Q1 2025" is converted to a start of `2025-01-01T00:00:00Z` and an end of `2025-03-31T23:59:59Z`.